**Q: I thought skill sharing in Claude was off everywhere until an admin enabled it. Is that right?**

Not everywhere, because the default depends on the organization. The Skill sharing toggle, which concerns members sharing skills they've created, is on by default for Team plans and for Enterprise plans that haven't set a skills preference.

The exception is organizations with HIPAA readiness or other regulated configurations. There, both skills and skill sharing are off by default, and an admin can enable them.

Two related toggles, "Share with organization" and "Share with groups," are also off by default. An owner manages the sharing toggles in Organization settings > Plugins & skills, on the "Policy" tab.